Anthropic's "The enterprise guide to securing coding agents" includes two questions about policy and code. For "Can policy be locked centrally?", a good answer is managed settings with hard-deny rules a local user can't override, and a weak one is per-developer config files plus an honor-system policy doc. For "Is the code the agent writes secure?", the guide notes that vulnerabilities can ship unless checks scale with code volume. It favors automated security review with a person approving high-risk changes and rates "The model is trained to write secure code" as weak.